**Where is the script's output when it finishes?**

*All my tool results are sent. What block signals that the code is done?*

Look for `code_execution_tool_result`. With programmatic tool calling on the Claude API, where Claude calls your tools from code (code execution version `code_execution_20260120` or later), this block arrives once every tool call is satisfied and the code completes:

```json
{
  "type": "code_execution_tool_result",
  "tool_use_id": "srvtoolu_xyz789",
  "content": {
    "type": "code_execution_result",
    "stdout": "Analysis complete. Top 5 customers identified from 847 total records.",
    "stderr": "",
    "return_code": 0,
    "content": []
  }
}
```

Its `tool_use_id` is the `srvtoolu_` ID of the code execution. The nested `code_execution_result` object has four data fields: `stdout`, `stderr`, `return_code` and `content`.